Finding the right Canva brand template for a "square post", a "story" or an "email header" means matching that asset-type keyword against each template's `title`. Once a match is found, its `id` goes to autofill, its `dataset[].label` values name the fields that autofill can populate, and its `thumbnail.url` provides a preview image. All of these come back from `GET /brand-templates?query={keyword}&ownership=organization`, which the Canva API reference in Anthropic's canva-creator skill (small-business plugin) documents for the Enterprise tier.